A tutor at an after-school program brings two lessons to adapt, one on understanding an article and one on drafting an opinion paragraph. He has no evidence of what his below-level students are missing, and he asks whether both lessons should target the same weakness.

They should not, according to the ELA reference of Anthropic's `k12-lesson-differentiation` skill. Without formative data, Claude is told to assume that the below-level student has gaps in the most proximal prerequisite, the nearest earlier skill, for the lesson's primary literacy skill. For a comprehension-focused lesson such as the article, the assumed gaps are vocabulary and fluency. For a writing-focused lesson such as the opinion paragraph, the assumed gaps are organizational and sentence-level structure. The assumption holds only while formative data is absent.